# Letter to a First-Time Agent Skill Author

Welcome aboard. Before you write your first Agent Skill for Claude Platform, here is how the pieces divide the work.

A Skill starts as a single file, `SKILL.md`, made of YAML frontmatter (the metadata) and Markdown instructions. The frontmatter holds a `description`, and each Skill has exactly one. Claude may have 100+ Skills available, and it picks among them by that field. Give it enough detail for Claude to tell when your Skill is the right one, and leave the implementation to the rest of `SKILL.md`.

Cover two things in the description: what the Skill does, and the triggers or contexts that call for it. Be specific, and include key terms. A Git commit helper shows the shape:

```yaml
description: Generate descriptive commit messages by analyzing git diffs. Use when the user asks for help writing commit messages or reviewing staged changes.
```

Mind the grammar too. The description gets injected into the system prompt, where an inconsistent point of view can cause discovery problems, so always use third person. "Processes Excel files and generates reports" is right. "I can help you process Excel files" speaks as "I", "You can use this to process Excel files" addresses "you", and both should be avoided.

Your Skill will probably grow. When it does, turn it into a directory and bundle extra files that Claude loads only when it needs them, an approach called progressive disclosure. From then on, treat `SKILL.md` like the table of contents in an onboarding guide: an overview that directs Claude to the detailed material.